**A warehouse agent that was rationing its tools**

The agent behind a warehouse operations app has 60 tools, covering stock counts, pick lists and carrier bookings. To get under a cap, its developer wrote a router that sent at most 20 schema-enforced tools per request, and trimmed optional parameters from several schemas.

After a move to Claude Sonnet 5.6, that workaround is no longer needed to satisfy the cap. Strict tools are tools marked `strict: true`, which holds their calls to the schema. Claude Sonnet 5.6 has higher schema complexity limits than Claude 5.5 and earlier models: one request can have 256 strict tools instead of 20, and the limits on optional and union-type parameters don't apply. All 60 tools fit within the strict tool count.

The other JSON Schema limitations still apply. Strict tool use supports a subset of JSON Schema, and most keywords outside JSON Schema return a 400 error on Claude Sonnet 5.6.